**Q: I want to put a "turn off chat" button in our Zoom Video SDK web app. I believe only the host can actually use it. Is that correct?**

Correct. Changing chat privileges in the Zoom Video SDK for Web is host only, according to the chat guide in the partner-built Zoom plugin for Claude. A chat privilege is the setting that decides what participants may send. The host changes it by calling `setPrivilege` on the chat client with one of three `ChatPrivilege` values from `@zoom/videosdk`:

```javascript
await chatClient.setPrivilege(ChatPrivilege.All);           // Allow all chat
await chatClient.setPrivilege(ChatPrivilege.NoOne);         // Disable chat
await chatClient.setPrivilege(ChatPrivilege.EveryonePublicly); // Public only
```

Your button would use `ChatPrivilege.NoOne`, and `ChatPrivilege.All` allows all chat again.